`scripts/office/soffice.py` and `pdftoppm` are the two converters in the slide-to-image workflow of the pptx skill in Anthropic's anthropics/skills repository. The first uses LibreOffice to turn the `.pptx` into a PDF. The second takes that PDF and writes JPEG files whose names begin with `slide`.

```bash
python scripts/office/soffice.py --headless --convert-to pdf output.pptx
pdftoppm -jpeg -r 150 output.pdf slide
```

In the full workflow, a cleanup command sits between these two lines and a listing command follows them.